**Q: New admin here. How do I control where people get their Claude Code plugins?**

Use **Plugin sources** in the Claude Code category of the Claude for Government **Config** page. It sets which marketplaces members can install Claude Code plugins from, and it has three options:

- **None**, the default.
- **Approved sources only**, paired with an **Approved plugin sources** list.
- **Any source**, paired with a **Blocked plugin sources** list.

If you choose **Any source**, two switches under Integrations, **Let members add plugin marketplaces** and **Let members add their own plugins**, narrow it while they are off. During Claude Code's early access, the category appears only once your agency has access.